**Q: The Adspirer Search Ads plugin is tagged "Verified" in the Claude marketplace. I take that to mean Anthropic confirmed who the developer is. Correct?**

Yes. "Verified" is the developer tier shown for Adspirer Search Ads, and the marketplace explains it this way: "Verified plugins come from developers whose identity Anthropic has verified." The developer in this case is Adspirer, so the label tells you that Anthropic has checked Adspirer's identity. If you are looking for the plugin by category, the Claude marketplace files Adspirer Search Ads under three of them: Marketing, APIs and Websites. The plugin itself runs Google Ads and Microsoft Advertising search campaigns from Claude.